# Worked example: totaling tokens from Claude API spans

A Claude Managed Agents session on `claude-sonnet-5-5` is created with `initial_events`, asks for a custom tool named `get_latest_version`, receives the result, and then runs bash. The organization has a telemetry destination (an OTLP endpoint registered in the Console), so the Claude API's OpenTelemetry spans reach the backend. This tracing is in beta and limited to the Claude API.

**Step 1: isolate API spans.** Filter on `service.name = claude-platform`. The spans that involve turns are:

```
anthropic.sessions.create  SERVER
└── anthropic.session.turn  stop_reason=requires_action
    └── anthropic.model_request
anthropic.sessions.events.send  SERVER
└── anthropic.session.turn  stop_reason=end_turn
    ├── anthropic.model_request
    ├── anthropic.tool_use bash
    └── anthropic.model_request
```

**Step 2: read the turns.** Each `anthropic.session.turn` (`gen_ai.operation.name=invoke_agent`) lasts from running to idle on one thread, meaning one agent's conversation. The first hangs under `sessions.create` because `initial_events` started it, and it runs longer than that request, which returns as soon as the turn starts. The tool result sent through `sessions.events.send` started the second. The values in `anthropic.session.turn.stop_reason` mirror the idle events; `retries_exhausted` is another value that can appear.

**Step 3: sum usage.** Three model calls produced three `anthropic.model_request` spans, and the session total is the sum of their `gen_ai.usage.*` attributes. The two turn spans contribute nothing, since they carry no usage. A session that uses outcomes would add its `anthropic.session.outcome_evaluation` spans.

**Comparison with a Messages API request.** There the API emits a SERVER span named like the SDK's CLIENT span, for example `anthropic.messages.create`, and attaches it under that span through the `traceparent` header. Its INTERNAL children are one `anthropic.model_request` per model run, one `anthropic.tool_use <name>` per server-tool use (`anthropic.mcp_tool_use <name>` for the MCP connector), and `anthropic.compaction`, with its own usage, when context compaction ran. Sum either SERVER spans or their model-request children, never both, and add compaction spans.